Every Monday, an office manager at a fintech startup copies each colleague's Claude spending and cap into a note by hand. A developer offers to replace the chore with a short Python script.

The startup is on Claude Enterprise, the only kind of organization the Spend Limits API serves. The Anthropic Python SDK exposes it under `client.beta.organization.spend_limits`. With an Enterprise Admin API key holding the `read:spend_limits` scope in `ANTHROPIC_API_KEY`, the script lists effective spend limits, the limits that actually apply to each member:

```python
import anthropic

client = anthropic.Anthropic()

effective_limits = client.beta.organization.spend_limits.effective.list(limit=20)

for effective_limit in effective_limits:
    scope = effective_limit.scope
    if scope.type == "user":
        amount = effective_limit.amount or "unlimited"
        print(f"{scope.user_id}: {effective_limit.period_to_date_spend} of {amount}")
```

The SDK fetches more pages during iteration, so `limit=20` is the page size. A null `amount` prints as "unlimited", and printed figures are minor units, cents for USD.